# Catalog: the 22 tool types in `MessageCountTokensTool`

The Claude Messages API counts the tokens in a Message at `POST /v1/messages/count_tokens`. Its reference defines `MessageCountTokensTool` as a union, meaning a value that can be any one of 22 tool types.

| Family | Count | Members |
|---|---|---|
| Custom | 1 | `Tool` |
| Bash | 1 | `ToolBash20250124` |
| Code execution | 4 | `CodeExecutionTool20250522`, `CodeExecutionTool20250825`, `CodeExecutionTool20260120`, `CodeExecutionTool20260521` |
| Toolsets | 2 | `BrowserToolset20260801`, `ComputerToolset20260801` |
| Memory | 1 | `MemoryTool20250818` |
| Text editor | 3 | `ToolTextEditor20250124`, `ToolTextEditor20250429`, `ToolTextEditor20250728` |
| Web search | 3 | `WebSearchTool20250305`, `WebSearchTool20260209`, `WebSearchTool20260318` |
| Web fetch | 4 | `WebFetchTool20250910`, `WebFetchTool20260209`, `WebFetchTool20260309`, `WebFetchTool20260318` |
| Tool search | 2 | `ToolSearchToolBM25_20251119`, `ToolSearchToolRegex20251119` |
| Wait | 1 | `WaitTool20261101` |

Several members have a distinguishing feature.

**`CodeExecutionTool20260120`** is the `tools` entry for version `code_execution_20260120`, which takes `code_execution_20250825` and adds REPL state persistence. The feature applies with programmatic tool calling: Python interpreter state, variable bindings for example, carries over between requests that reuse the container. `CodeExecutionTool20260521` is likewise described as a code execution tool with REPL state persistence.

**`WebFetchTool20260309`** is the web fetch version with a `use_cache` parameter for bypassing cached content.

**`WaitTool20261101`** gives the model something to call when it has no work left until a running tool call produces a result. Anthropic's reference says to declare it from the first request of a conversation so that `tools` stays the same throughout. The declaration becomes mandatory once `messages` contains a `tool_result` with `status` set to `running`, or a later result for that same call.